What it found, what it recommends and why, and a single question for the user: that three-part shape repeats each time Claude Code pauses in the single-agent-loop-kit support-desk exercise. The runbook says to expect four pauses. One follows the audit, with evidenced verdicts per subagent. One precedes the paid run, covering the eval, conversation count and token estimate. One follows the baseline, with the score, actual tokens against estimated, reasons for failures and any chain of subagents lacking a task. The last follows the fold, listing before and after numbers and the tasks that changed. The runbook calls these stops check-ins.